"Read both, total from one" is the rule that the month-end-prep skill in Anthropic's Small Business plugin applies when two accounting ledgers are connected. Claude asks which ledger holds the books being closed and names it in the close packet as the source of record. Every total, and the reconciliation itself, runs against that named ledger. The other is read only for what it uniquely holds, such as a bank feed the first one lacks or a bill register.